`zoomSdk.config()` is the first call in the camera mode quick start of the Zoom plugin, part of Anthropic's knowledge-work-plugins repository. The code imports `zoomSdk` from `@zoom/appssdk`, passes `version: '0.16'`, and lists twelve capabilities for Zoom Apps SDK Layers API camera mode, covering the rendering context, the draw and clear calls, and messaging.

```javascript
import zoomSdk from '@zoom/appssdk';

const config = await zoomSdk.config({
  capabilities: [
    'getRunningContext',
    'runRenderingContext', 'closeRenderingContext',
    'drawParticipant', 'clearParticipant',
    'drawImage', 'clearImage',
    'drawWebView', 'clearWebView',
    'postMessage', 'onMessage',
    'onRenderedAppOpened'
  ],
  version: '0.16'
});
```